A weekly update whose content always comes from the same places can be drafted from a template plus a list of sources. In the sample prompt in Anthropic's Claude Cowork product guide, the format is `~/Reports/weekly-template.md`, shipped items come from the Asana "Done this week" list, metrics from `~/Reports/metrics.csv`, and blockers from the #eng-blockers Slack channel since Monday. Claude Cowork returns a completed draft following the template's structure, which the guide describes as grounded in real files and real messages.